The vendor-link application serves companies that use Claude inside another software maker's product, for example a coding assistant or a customer support tool. It comes into play when that vendor asks the company to apply to Anthropic for zero data retention or for Enterprise Frontier Safeguards (EFS, in beta), and it concerns the requests that the company sends through the vendor's product. A company that received no such request from a vendor follows the regular "Apply for Enterprise Frontier Safeguards" process instead.